Mei teaches a coding club and found a browser-based editor that can run her Claude-powered quiz generator. The editor's sample project has a settings file with a blank line where her credential could be typed.

Two checks come first. Uploading a Claude API key to a third-party tool or platform, whether a web-based IDE, a cloud provider or a CI/CD platform, gives the developer of that tool access to her Claude Console account. If Mei doesn't trust the provider's reputation, she shouldn't trust it with the key. If she does trust it, the way she supplies the key still matters: with a third-party provider, the key is always added as an encrypted secret. Typing it into the settings file is the wrong move, since the key should never be included directly in code or configuration files.